The renewal check for a Claude Enterprise MCP tunnel install comes down to reading the server certificate's expiry date, for installs on a setup token or your own certificate authority (CA). Working renewal keeps that date roughly 30 days out or further. If it's nearer, or already past, treat the certificate as expired or not renewed. A more distant date is inconclusive, so come back once that date is less than 30 days away. Run the check on every install of the stack.